**`sandbox_runner.py` in the Daytona demo**

`sandbox_runner.py` is the script that the claude-quickstarts Daytona demo uploads to each Daytona sandbox and starts there. It decodes the sessions token, a credential scoped to one session, from the `ANTHROPIC_WORK_SECRET` environment variable, builds the client with that token, and calls `handle_item()`. The file is an identical copy of the runner in the repository's `modal/` demo. Its own log is written to `/tmp/runner.log` inside the sandbox.